Retry logic for a Claude Tag Bundle's repository and plugin lists should follow a fixed order: read the list, compare it with what you wanted, and resend with exponential backoff only when the change is still missing. Keep the attempts limited, because certain causes don't go away. The reason for reading first is that the failed request may have been saved: partly or fully for repositories, and as the whole change for plugins. This procedure applies to a `503` from the Claude Tag API, a beta for Claude Enterprise organizations only.